**I inherited an eval set for our Claude support bot. What do I check before relying on it?**

Read the cases first, then audit all three parts: the cases, the runner that feeds them to the app, and the grader that scores the outputs. Do this before deciding how much to reuse.

Two questions should go directly to the person who owns the eval, because you shouldn't infer the answers. First, are the inputs still representative of real traffic? Second, where did the expected outputs come from? They may be human-written, human-verified, or a model's outputs, and in the last case you need to know which model. That detail matters because expected outputs taken from a model you are comparing make reference-match scoring reward imitation of that model.